# Anthropic's Approach to GDPR and Related Privacy Issues

Anthropic, the company behind Claude, answers the question of how it approaches GDPR and related issues by describing a method. It treats data privacy and security holistically, which means that it weighs several considerations together.

Two inputs go into that assessment. The first is the body of privacy laws and regulations from around the world. The second is what Anthropic's customers need. Anthropic examines these two side by side. Although the question names GDPR, the answer is worldwide in scope and covers security as well as privacy.

The assessment also has a specific setting. Anthropic considers laws and customer needs in the context of artificial intelligence and large language models, a context it describes as unique.

For an account of how Anthropic handles personal data, three resources are available:

1. The Privacy Policy
2. The Data Processing Addendum
3. Help Center articles

A reader can therefore separate two kinds of information. Anthropic's statement of approach says what it weighs (global privacy law and customer needs) and in which setting (AI and large language models). The Privacy Policy, the Data Processing Addendum and the Help Center articles are where Anthropic explains its handling of personal data.